A site-reliability engineer wants to time every browser action her agent takes. She has started pasting the same stopwatch lines into each method of her driver, and there are many methods.

The Anthropic TypeScript SDK's beta browser toolset (`browser_toolset_20260801`) offers one place for such code. In her subclass of `BetaAbstractBrowserToolset20260801`, she overrides `execute(ctx, name, input)`, starts the timer, calls `super.execute(...)` with those arguments, and records the elapsed time afterward. A driver that only relays commands can skip `super` and forward every call to a remote browser.

`execute` runs after `urlPolicy`, `filePolicy` and `confirm`, so nothing checks an input that she changes there: a URL rewritten inside `execute` is not seen by her URL policy. Overriding `execute` also marks every member as served, so she turns off the members her driver lacks in the `configs` option.